**Q: Where do the command and skill files sit inside Anthropic's Legal Productivity Plugin?**

The plugin's README lays out the `legal/` folder of `anthropics/knowledge-work-plugins` like this:

```
legal/
├── .claude-plugin/plugin.json
├── .mcp.json
├── README.md
├── commands/
│   ├── review-contract.md
│   ├── triage-nda.md
│   ├── vendor-check.md
│   ├── brief.md
│   └── respond.md
└── skills/
    ├── contract-review/SKILL.md
    ├── nda-triage/SKILL.md
    ├── compliance/SKILL.md
    ├── canned-responses/SKILL.md
    ├── legal-risk-assessment/SKILL.md
    └── meeting-briefing/SKILL.md
```

At the top level are `.claude-plugin/plugin.json`, `.mcp.json` (where tool connections are configured) and `README.md`. The `commands/` directory holds five Markdown files, each named after a slash command, so `triage-nda.md` matches `/triage-nda`. Under `skills/`, each of the six skills has its own folder containing one `SKILL.md` file.